If Claude Code reports "Remote Control is disabled by your organization's policy" without telling you to contact your organization admin, open `/status` and read the `Organization configuration` line. Seeing `HIPAA` there points to the HIPAA configuration, under which Remote Control, the feature for continuing a local session from another device, starts out off. Ask an Owner to enable it, which becomes possible after the unified HIPAA configuration has been applied. Restart Claude Code once the Owner has done so.